"users can pay with USDC only, no ETH required" is the claim made in the description of a Circle Skills skill, which says that payments are gas-abstracted. The skill puts USDC into a Circle agent wallet using the `circle` CLI. Of the two top-level paths it covers, one is a fiat on-ramp: buying USDC with USD. In the plugin's Claude marketplace listing, this skill is named fund-agent-wallet.